`client.messages.create()` takes over from `client.completions.create()` in the `anthropic` Python SDK 1.x. In the pair below, the question moves out of the `HUMAN_PROMPT`/`AI_PROMPT` string into a `user` message, the token limit keeps its value of 256 under a new name, and the model changes from the retired `claude-2.1` to `claude-opus-5-6`. The last line joins the reply's text blocks for printing.

```python
# 0.x
completion = client.completions.create(
    model="claude-2.1",
    max_tokens_to_sample=256,
    prompt=f"{HUMAN_PROMPT} Why is the sky blue?{AI_PROMPT}",
)

# 1.x
message = client.messages.create(
    model="claude-opus-5-6",
    max_tokens=256,
    messages=[{"role": "user", "content": "Why is the sky blue?"}],
)
print("".join(block.text for block in message.content if block.type == "text"))
```